**Extended thinking modes: adaptive and budgeted**

Extended thinking in the Claude API comes in two modes, and the model determines which one applies. Adaptive thinking is for Fable / Mythos 5/5.1/5.2, Opus 4.6+ and Sonnet 4.6+. The budgeted mode is for older models, with a `budget_tokens` value N that is at least 1024 and smaller than `max_tokens`.

```typescript
// Fable / Mythos 5/5.1/5.2, Opus 4.6+, Sonnet 4.6+
thinking: { type: "adaptive" }

// Older models
thinking: { type: "enabled", budget_tokens: N }
```